**How to load the ticket data and score a random baseline in Python**

These steps follow "Classification with Claude", a Claude Cookbook guide published May 19, 2024, which sorts insurance support tickets into 10 categories.

**1. Read the two data files.** Both are tab-separated, so pandas needs `sep="\t"`. Each row becomes a dictionary with a `"text"` key and a `"label"` key.

```python
import pandas as pd

data = {"train": [], "test": []}

def dataframe_to_dict_list(df):
    return df.apply(lambda x: {"text": x["text"], "label": x["label"]}, axis=1).tolist()

test_df = pd.read_csv("./data/test.tsv", sep="\t")
data["test"] = dataframe_to_dict_list(test_df)
train_df = pd.read_csv("./data/train.tsv", sep="\t")
data["train"] = dataframe_to_dict_list(train_df)
```

**2. Collect the categories and split the test set.** The category names come from the training data. The 68 test tickets are separated into inputs (`X_test`) and expected answers (`y_test`).

```python
labels = list(set(train_df["label"].unique()))
X_test = [example["text"] for example in data["test"]]
y_test = [example["label"] for example in data["test"]]
```

**3. Run a classifier that only guesses.** It ignores the ticket text and returns any label. Here `evaluate` is the guide's scoring function, which runs a classifier over the test tickets, prints metrics and draws a confusion matrix.

```python
import random

def random_classifier(text):
    return random.choice(labels)

evaluate(X_test, y_test, random_classifier)
```

**4. Read the result as a floor.** With 10 categories, chance should land near 10% accuracy, and the guide's sample run scored 0.16 on the 68 tickets. The run does two jobs: it verifies that the evaluation code works, and it sets a lower bound that any real approach should beat by a wide margin. The gap above that bound measures the value that context engineering adds.